Separating plugin marketplaces with uploaded Plugins from those synchronized from Git takes a single optional filter in the Anthropic Terraform provider. Uploaded ones match `manual`, while repository-synchronized ones match `github`, `gitlab` or `public_git`. Anthropic's catalog has the value `directory`, which appears among the available values even though the catalog is never listed in the results. The filter is the `source` argument on the `anthropic_beta_plugin_marketplaces` data source, for example:

```hcl
source = "github"
```